Click and pytest illustrate a rule for writing the runner of a Claude app eval: follow the idiom the codebase already uses. If the repository has a `scripts/` directory full of Click command-line tools, the runner becomes one more Click CLI. If everything in the project is pytest, the runner is written as a pytest test. In both cases it stays simple.